**Workflow options for scANVI label transfer**

scANVI label transfer, which moves cell type annotations from a reference atlas to query data, can follow three workflows, as listed in the label transfer reference of the scvi-tools skill in Anthropic's bio-research plugin. The first trains a new scANVI model on the reference and then maps the query. The second loads an existing pre-trained model, for example from Model Hub. The third uses scArches to extend an existing model with query data, an option that preserves the reference.